**A denied custom tool call that ran anyway**

In Claude Managed Agents, denying a custom tool call is meant to keep it from executing. A Python app can still see such a call run if it relies on an outdated Anthropic SDK, because older builds of one helper can execute denied calls. That helper is the beta session tool runner, created with `client.beta.sessions.events.tool_runner`, and the remedy is moving to the newest `anthropic` release.